The prototype of a bike-share support agent was written in Python with `AnthropicVertex`. Production will be in Go, with a C# admin tool, and a search for that class name in those SDKs isn't the way to find the client. The team wants each city operator's requests attributed on Claude Models on Google Cloud (Google managed).

Each language names the client for that platform differently:

- Go: `vertex.WithGoogleAuth()`
- C#: `AnthropicVertexClient`
- Java: `VertexBackend`
- PHP: `Anthropic\Vertex\Client`
- Ruby: `Anthropic::VertexClient`
- Rust: `vertex::Client`

Attribution relies on a user profile ID, which identifies the end customer behind a request. Use the latest version of whichever client applies and hand the operator's ID to its user profile argument. The client then sends it as the `anthropic-user-profile-id` header; on this platform the ID stays out of the request body.